# Decision guide: which access.json key to change in the Telegram plugin

The Telegram plugin for Claude Code takes its triggering and delivery behavior from `~/.claude/channels/telegram/access.json`. Each situation below points to one key, which can be changed with `/telegram:access set <key> <value>`.

**A phrase should count as mentioning the bot.** Add a regular expression to `mentionPatterns`. The key is an array, its patterns are case-insensitive, and `["^hey claude\\b"]` is a typical value. In groups with `requireMention: true`, a match against any pattern is one of the triggers, alongside a structured `@botusername` mention and a reply to one of the bot's messages.

**No reaction shows up on incoming messages.** Look at `ackReaction`, which sets the emoji the bot reacts with on receipt. An empty string switches the reaction off. Otherwise the emoji must come from Telegram's fixed whitelist, which includes 👀, and anything outside that list is silently ignored.

**Long replies should be split at a different size.** Adjust `textChunkLimit`, the threshold for dividing a reply into several messages. The plugin's example configuration sets it to 4096, and Telegram rejects messages longer than 4096 characters.

**Replies are cut at awkward places.** Check `chunkMode`. The `length` strategy cuts at the limit, while `newline` prefers to break at paragraph boundaries.

**The pieces of a split reply should be threaded differently.** Set `replyToMode`, which has exactly three values. Choose `first` to thread only the first chunk under the inbound message, `all` to thread every chunk, or `off` to send all chunks standalone. The default is `first`.

```
/telegram:access set ackReaction 👀
/telegram:access set mentionPatterns '["^hey claude\\b", "\\bassistant\\b"]'
```